The Messages API stands alone as the listed API for Claude's multilingual support on four platforms:

- Amazon Bedrock
- Amazon Bedrock (bedrock-runtime)
- Claude Models on Google Cloud (Google managed)
- Microsoft Foundry

Multilingual support is Claude's handling of input and output in many languages. On these four platforms its status is Available for all models, and Managed Agents is not listed for it.